**Q: Quick check: a Zoom account's webinar registration settings have their own path under the account's settings, readable with GET and editable with PATCH, correct?**

Correct. The Accounts reference in the Zoom plugin for Claude, a partner-built plugin in Anthropic's repository anthropics/knowledge-work-plugins, lists two Zoom Accounts API operations on that path:

```
GET   /accounts/{accountId}/settings/registration
PATCH /accounts/{accountId}/settings/registration
```

The `GET` request gets an account's webinar registration settings and has the operation ID `accountSettingsRegistration`. The `PATCH` request on the same path updates them and has the operation ID `accountSettingsRegistrationUpdate`. The path ends in `registration` and does not contain the word webinar, even though both operations concern webinar registration settings.